A university procurement officer, Adaeze, has issued a new purchase order (PO) number for the fiscal year, and Claude invoices still go to a colleague who retired. She has been forwarding emails and writing the right number onto printouts by hand.

On a Claude Enterprise plan, both details can be edited in Organization settings > Billing, where the PO number and the invoice recipients are kept. Editing requires being an Owner or Primary Owner, or holding a custom role with the Billing permission set to "Can manage". If the fields appear read-only to Adaeze, she asks an owner or the Anthropic account manager to make the change. The update affects only invoices issued afterward, so invoices she already holds keep the old details. One exception matters: plans billed through AWS Marketplace don't have these settings.